**"Large workflow" warning in Claude Code: did it throttle my run?**

*Saw `Large workflow` under the input box. Is my run paused?*

It isn't. That warning is purely advisory, and Claude Code neither pauses nor limits the dynamic workflow (the background script orchestrating your subagents) when it appears.

By default, either of two conditions triggers it: the workflow schedules more than 25 agents, or its projected token total goes past 1.5 million. The text shows up on the run's progress line in the task panel below the input box and directs you to `/workflows`, where you can stop the run. If you do nothing, the run continues. Picking a size guideline yourself changes the agent threshold, and sessions with ultracode on don't show the warning.